Hannah, a technical writer who builds her company's help site, has just told Claude Code to trust the internal domain that it kept getting blocked from. Her plan for checking the result was to rerun the whole publishing task and watch whether it stalled again.

A direct check is available. She is configuring auto mode, in which a classifier reviews tool calls in place of routine permission prompts, and `autoMode.environment` tells that classifier which repos, buckets and domains are trusted. After adding a destination there, or after running `/auto-mode-setup` to have Claude Code draft the entries, she confirms the change took effect with this command:

```bash
claude auto-mode config
```

Once she has confirmed it, Hannah asks Claude to retry the blocked action so the classifier checks the call again.